# Creating, changing, listing and removing user profiles in Python

Changing a user profile through the Anthropic Python SDK is a POST to /v1/user_profiles/{user_profile_id}, reading it is a GET on that path, and removing it is a DELETE. The collection path /v1/user_profiles accepts POST to make a profile and GET to list profiles. Making, reading and changing each yield a `BetaUserProfile`, listing yields a `SyncPageCursor[BetaUserProfile]`, and removal yields a `BetaDeletedUserProfile`. These beta operations are the `update`, `retrieve`, `delete`, `create` and `list` methods of `client.beta.user_profiles`.

```python
profiles = client.beta.user_profiles   # client is the SDK client
new = profiles.create(**params)                        # BetaUserProfile
changed = profiles.update(user_profile_id, **params)   # BetaUserProfile
current = profiles.retrieve(user_profile_id)           # BetaUserProfile
page = profiles.list(**params)                         # SyncPageCursor[BetaUserProfile]
gone = profiles.delete(user_profile_id)                # BetaDeletedUserProfile
```